A piano-practice coach sends easy questions to Claude Sonnet 5.6 and harder theory questions to Claude Fable 5.2, and both prompts start with the same long method book. The developer expected rereading that book on Claude Fable 5.2 to cost four times as much, because its input price is $8 per million tokens (MTok) against $2. It costs only twice as much.

That reread is a cache hit, a read of a prompt prefix from the prompt cache, and each model prices it as its own fraction of base input:

- 0.025x: Claude Fable 5.2, Claude Mythos 5.2, Claude Fable 5.1, Claude Mythos 5.1
- 0.05x: Claude Opus 5.6, Claude Opus 5.5, Claude Sonnet 5.6, Claude Sonnet 5.5
- 0.1x, the standard multiplier: all other models

So $8 × 0.025 gives $0.20 / MTok on Claude Fable 5.2, and $2 × 0.05 gives $0.10 / MTok on Claude Sonnet 5.6.